**Q: Every call resends the same system prompt and tools, and I pay for them each time. What's the fix, and can I keep today's date at the top?**

Use prompt caching on the Claude API, starting with automatic caching. Add an explicit breakpoint on the static prefix when many independent conversations share it, or when layers of the prefix change at different rates. A breakpoint is a `cache_control` marker on a block, shown here in Python:

```python
"system": [
    {"type": "text", "text": SYSTEM_PROMPT, "cache_control": {"type": "ephemeral"}}
]
```

If calls are more than five minutes apart, use the 1-hour TTL. As for the date, dynamic content must not sit above the breakpoint. Move it into the newest user turn.